**I assumed the Anthropic PHP SDK is hard-wired to Guzzle. Our project already has a different HTTP client. Are we stuck?**

You aren't. For HTTP, the Anthropic PHP SDK relies on PSR-18, the PHP standard interface for HTTP clients, and it automatically discovers whichever PSR-18 client is installed. If your existing client implements PSR-18, the SDK can find it.

Guzzle is a recommendation, and the reason is streaming: when Guzzle is the discovered client, the SDK configures it to stream Claude API responses with no additional setup. With another client, streaming depends on whether that client returns the response body incrementally.